**Shape of a `/usage` row (Claude for Government Analytics API, beta)**

A `/usage` row has `starting_at`, `ending_at`, `group`, and a `usage` object with token and request counts:

```json
"usage": {
  "uncached_input_tokens": 297877,
  "cache_creation": {
    "ephemeral_1h_input_tokens": 0,
    "ephemeral_5m_input_tokens": 458327
  },
  "cache_read_input_tokens": 5718706,
  "output_tokens": 166493,
  "total_tokens": 6641403,
  "server_tool_use": {
    "web_search_requests": 0
  },
  "requests": 124
}
```

When the request includes `group_by[]=actor`, the member is described in `group.actor` by `type` (which is `user_actor`), `user_id`, `name`, `email_address`, and `deleted`.